No extra storage results from marking a Claude tool call as running, provided the conversation isn't on a message thread. The application does the waiting and tracks open calls, and the Messages API learns their state from the conversation. The feature behind this, async tools, is eligible for zero data retention (ZDR). Its eligibility is subject to restrictions for Covered Models. It also doesn't carry over to message threads, which are not eligible for ZDR.